**Self-check: streaming thinking summaries on Claude Platform**

Mark each statement true or false, then read the explanation.

**1. The pattern exists to let people see how Claude arrived at its answer.**
True. A Claude API request with `display` set to `"summarized"` in its `thinking` field streams a summary of the thinking, and the answer comes after it.

**2. Only Claude 5-generation models support it.**
False. The earlier models `claude-opus-4-8`, `claude-opus-4-7`, `claude-opus-4-6`, `claude-sonnet-4-6`, `claude-opus-4-5-20251101` and `claude-haiku-4-5-20251001` are supported. So are `claude-opus-5-6`, `claude-opus-5-5`, `claude-opus-5`, `claude-sonnet-5-6`, `claude-sonnet-5-5`, `claude-sonnet-5`, `claude-haiku-5-5`, `claude-fable-5-2`, `claude-fable-5-1`, `claude-fable-5`, `claude-mythos-5-2`, `claude-mythos-5-1`, `claude-mythos-5` and `claude-mythos-preview`.

**3. Zero data retention (ZDR) applies without conditions.**
False. The feature is ZDR eligible, but Covered Models are subject to restrictions.

**4. A thinking block's signature is streamed ahead of its summary text.**
False. The signature is the final piece of the block. When a conversation will go on to another turn, the SDK's helper should construct the final message so the signature is not dropped.

**5. A pause partway through the summary shows that the stream is broken.**
False. Thinking text is bursty: it can arrive in big chunks, with pauses in between.